**`Elicitation` and `ElicitationResult`**

`Elicitation` and `ElicitationResult` are TypeScript-only hook events in the Claude Agent SDK. An elicitation is a request for user input that an MCP (Model Context Protocol) server makes mid-task. The `Elicitation` callback runs when the server makes that request and can respond to it programmatically. The `ElicitationResult` callback runs when a user responds and can modify or block the response before it returns to the server.